An in-house M&A lawyer worries that a batch contract review will ignore how his team organizes diligence, what it treats as material, and how it likes work formatted. He also wants the details of the current deal taken into account.

The `tabular-review` skill in the `corporate-legal` plugin of Anthropic's `anthropics/claude-for-legal` repository tells Claude to load context first. The practice profile supplies diligence structure, materiality thresholds and house format preferences:

```
~/.claude/plugins/config/claude-for-legal/corporate-legal/CLAUDE.md
```

When the work concerns a specific deal, Claude is also to read that deal's context file:

```
~/.claude/plugins/config/claude-for-legal/corporate-legal/deals/[code]/deal-context.md
```

The third item is conditional on the user already having one: an existing schema file, `.review-schema.yaml`, which defines the review table's columns.